**When Anthropic's approval of customer-owned storage is paused**

Anthropic can pause or withdraw its approval of customer-owned storage for a user profile that uses Claude on Google Cloud's Agent Platform. A region in that situation is not applying the storage control. The Claude API signals this in the profile's Google-managed data controls, a beta object, where the region's entry in `storage.status` reads `suspended`. That differs from `failed`, which concerns a bucket that did not pass verification. The type name for the approval case is `BetaGoogleManagedStorageRegionSuspended`.